The workspace for customers who aren't eligible for zero data retention (ZDR) must be set up before their requests reach the Claude models that your terms cover. ZDR access is broad: within the organization serving your customers, it reaches all workspaces that lack 30-day retention, even the Default Workspace. For a company that has Legacy ZDR, the action that grants this access is accepting the Platform Zero Data Retention terms in the Verification Portal.